# Clocks in an MCP tunnel deployment

Time enters MCP tunnel troubleshooting in Claude Enterprise in several places, and each clock asks for a different response.

The shortest belongs to OAuth metadata. For a connector that uses a Tunnel OAuth configuration or split metadata, two ways for Claude to find the OAuth endpoints, Claude saves the MCP server's metadata together with the authorization server's. Provided both reads succeed, a saved copy older than 5 minutes is replaced at a sign-in.

A longer clock starts when either read fails. Claude can then rely on its saved copy for as long as 24 hours, and an edit to either document, such as a corrected `resource`, waits with it. Neither clock can be reset by hand, because the saved copy can't be cleared. The issuer and endpoints in a Tunnel OAuth configuration stand outside both clocks, since the copy has no effect on them.

A third wait has no fixed length. When the setup component of a tunnel install gets a 503, you run setup again later and keep the same setup token. This differs from a 403 with a message other than `Permission denied` or `Tunnel management API is not enabled`. That error requires checking each restriction the organization uses, and a new token doesn't help. For the IP allowlist and Tenant Restrictions, use the `HTTP 403 Forbidden` fixes.

The last clock counts down. Connect tokens and setup tokens follow the organization's setting for new API keys. With new keys disallowed, an Owner sees **Creating tunnel tokens is turned off for this organization** while existing tokens run until they expire. Ask the Anthropic account team how to allow new API keys before a connect token reaches its expiry.